**`ANTHROPIC_WORKSPACE_ID` is read differently from its neighbors**

`ANTHROPIC_WORKSPACE_ID` supplies `workspace_id` to `WorkloadIdentityCredentials` in the Python example of Okta Workload Identity Federation for the Claude API. It is the only one of the four identifiers read with `os.environ.get`:

```python
federation_rule_id=os.environ["ANTHROPIC_FEDERATION_RULE_ID"],
organization_id=os.environ["ANTHROPIC_ORGANIZATION_ID"],
service_account_id=os.environ["ANTHROPIC_SERVICE_ACCOUNT_ID"],
workspace_id=os.environ.get("ANTHROPIC_WORKSPACE_ID"),
```

The other three use bracket lookup. A fifth variable, `OKTA_ISSUER`, is not an argument of the class; it provides the base of the Okta token URL, to which `/v1/token` is appended.